**How to zip a Claude plugin so claude.ai accepts it**

Two archive layouts work for a plugin uploaded to claude.ai. In the first, the plugin folder, such as `expense-reports`, is the only entry at the top of the zip. In the second, the zip contains what is inside that folder with no wrapping folder. An extra level of nesting above the manifest breaks the upload, and so do stray files placed next to the plugin folder. Both mistakes produce the error `plugin.json must be at .claude-plugin/plugin.json at the zip root (or inside a single top-level directory)`.